Ringing, connected, ended and log completed: these four call events are the ones a host page acts on in the Zoom plugin's pattern for Zoom Phone Smart Embed. Their type strings are `zp-call-ringing-event`, `zp-call-connected-event`, `zp-call-ended-event` and `zp-call-log-completed-event`. A `switch` on `payload.type` sends all four to `handlePhoneEvent(payload)`, while unlisted types are left unhandled by a default branch holding only a `break`. The routing appears in the Smart Embed bridge example of the plugin's phone skill, in anthropics/knowledge-work-plugins.

```javascript
case 'zp-call-log-completed-event':
  handlePhoneEvent(payload);
  break;
default:
  break;
```